A board-game rules assistant sends a long rulebook at the start of every prompt and relies on Claude reusing that repeated opening. The developer notices that reuse fails whenever the app drops from its quicker setting to the normal one under load.

This is expected when Claude's fast mode meets prompt caching, the feature that reuses a cached prefix of a prompt. Requests at different speeds don't share cached prefixes. A rulebook cached by `speed: "fast"` requests to Claude Opus 5.5 isn't available to a standard-speed request, so falling back from fast to standard results in a prompt cache miss. The developer has two options after a `429`: fall back and accept the miss, or stay at fast speed and let the SDK's automatic retries wait out the `retry-after` delay, which is typically short for fast mode rate limits.